**Tracing why a coverage requirement was or was not satisfied**

To check the reasoning on a single policy requirement, a payer reviewer needs five items side by side: the requirement's wording, its MET/NOT_MET/INSUFFICIENT status shown with a visual indicator, a confidence expressed as a percentage, numbered clinical facts drawn from the submitted documentation, and an explanation of the status. Anthropic's Prior Authorization Review skill in the anthropics/healthcare repository has Claude supply these for each criterion in `outputs/audit_justification.md`, under the heading Criterion-by-Criterion Evaluation.